After ninety exchanges about venues, caterers and seating, a wedding-planning assistant's conversation has grown unwieldy. The developer wants to swap the old turns for a short recap.

The conversation lives in a message thread, a Claude Messages API beta (header `message-threads-2026-08-12` on every request). Threads are append-only, so earlier turns can't be replaced with a summary, and setting the `compaction` parameter on a request with `thread` returns a 400. Write the summary in application code and open a new thread with it as an ordinary message:

```json
{
  "thread": {"type": "create"},
  "messages": [{"role": "user", "content": "Summary so far: 120 guests, barn venue booked, caterer undecided. Compare the two catering quotes."}]
}
```

Add `system` and `tools` to this body, since a create request carries them. Later turns continue from the new response's `id`.